To create users through the Zoom Users API, an integration sends POST to `/users`, the operation with ID `userCreate`; listing them is GET on the same path, with ID `users`. Working on a single user means adding the ID to the path. There, reading is GET `/users/{userId}` (`user`), changing is PATCH `/users/{userId}` (`userUpdate`) and removing is DELETE `/users/{userId}` (`userDelete`). These five operations appear under the Users tag in the endpoint inventory of the Zoom plugin in anthropics/knowledge-work-plugins.